`date`, `time` and the timestamp types have numeric string encodings in Snowflake SQL API v2 results, as described by the snowflake-api skill in Anthropic's claude-tag-plugins repository. A `date` is integer days since epoch, such as `"18262"`. `timestamp_ltz` and `timestamp_ntz` are seconds since epoch, and `time` is seconds since midnight, all with 9 decimal places, as in `"82919.000000000"`. `timestamp_tz` appends a space and an encoded offset; subtracting 1440 gives minutes, so `"1616173619.000000000 1500"` has offset 60, or `+0100`.